**Edited my history, got a 400. Why not just a cache miss?**

*I figured the worst outcome of tweaking an old message in a Claude API conversation was paying to rebuild the prompt cache. Instead my request failed. I do pass thinking blocks back.*

On Claude models with preserved thinking, that assumption doesn't hold. Thinking blocks carry Claude's reasoning from earlier turns, and a request that sends them back can get a 400 error if you have edited the tools, the system prompt, or an earlier message.

The safer pattern is to leave what you already sent unchanged. If you need a new instruction and your model supports mid-conversation system messages, append a `{"role": "system"}` message with the instruction as its text. That also keeps the cached prefix matching.